Festival programmers use a Claude-based tool to assemble a film festival's printed schedule, a job with many stages. Halfway through, nobody can tell which stages are finished, so the developer keeps typing "where are you up to?" into the chat.

The instructions already live in an Agent Skill, a folder whose `SKILL.md` file tells Claude how to do a task. For an especially complex workflow, that file can carry a progress checklist in a code block. Claude copies the block into its response and checks off each line as it works:

````markdown
Copy this checklist and check off items as you complete them:

```
Task Progress:
- [ ] Step 1: Collect film running times
- [ ] Step 2: Assign screens and slots
- [ ] Step 3: Check for overlaps
- [ ] Step 4: Write the listings
```
````

The ticked boxes help two parties at once. Claude keeps its place in the multistep job, and the developer can see how far the schedule has come.